**What wording brings up the assessment skill**

A product counsel named Tomás does not remember command names. He wants to know whether ordinary phrasing is enough to signal that he needs a privacy write-up for a launch.

In Anthropic's anthropics/claude-for-legal repository, the privacy-legal plugin's `pia-generation` skill lists in its description when it should be used. The skill, which drafts a Privacy Impact Assessment (PIA), is meant for moments when the user says one of these:

- "write a PIA"
- "privacy impact assessment for"
- "do we need a PIA for this"
- "privacy review this feature"

It is also meant to be used when the user describes a new data processing activity. One of the listed phrases is a question, and the skill's workflow covers it: a check on whether a PIA is needed at all comes before any drafting.